Two requests can return the same inventory figures to Claude in a `tool_result` block and get differently shaped replies from the Claude API. In one, Claude thinks about the figures before going on. In the other, it responds with nothing but text and produces no more thinking until another `user` message is sent. Both have thinking turned on. The first has interleaved thinking, which permits thinking between tool calls, and the second lacks it.